Anyone moving the Claude Managed Agents OpenShell sandbox demo in anthropics/claude-quickstarts off its Docker driver has to modify the demo first. One reason is the working directory, which becomes `/sandbox` in place of the image's `WORKDIR`. Another is image delivery, since a cluster gets the image by pulling it from a registry. The alternative NVIDIA OpenShell drivers that need such changes are Kubernetes and MicroVM, and the `/sandbox` working directory applies to both of them.